**Q: I thought that once you add retrieval to a text-to-SQL prompt, you drop the examples and the step-by-step reasoning. True for Claude's Cookbook recipe?**

No, it keeps all three. The Claude Cookbook's Text to SQL guide (Python, September 23, 2024) combines Retrieval Augmented Generation (RAG), which fetches only the relevant columns, with few-shot chain-of-thought prompting, meaning worked examples that show reasoning before the answer. XML tags separate the parts:

- `<schema>` holds the retrieved columns.
- `<examples>` holds worked examples, each with a question, a thought process and SQL.
- `<query>` holds the user's question.

The prompt closes with these instructions to Claude:

```
Within <thought_process> tags, explain your thought process for creating the SQL query.
Then, within <sql> tags, provide your output SQL query.
```

Retrieval changes only what goes inside `<schema>`.